Does a thinking variant need wrapping before it goes into a Claude API request in C#? It does not. A developer instantiates the concrete class for the desired mode and places it straight into the object initializer of `MessageCreateParams`. The line works because the Anthropic C# SDK defines an implicit conversion from the concrete variant classes to the property's declared type, which is `ThinkingConfigParam?`.

```csharp
// Inside new MessageCreateParams { ... }
Thinking = new ThinkingConfigAdaptive { Display = Display.Summarized },
```